**Q: Doesn't "legacy" mean deprecated and unusable? Our dashboard tags Claude Haiku 4.5 that way and I'm nervous about next quarter's roadmap.**

Legacy doesn't mean gone. The full lifecycle status of Claude Haiku 4.5 is Active (legacy), and you can still call it. The model was released on October 15, 2025, and its retirement is set for not sooner than October 15, 2026. Read that wording carefully for roadmap purposes: it gives the earliest point at which retirement could happen, not a fixed shutdown day. The legacy label tells you a newer model has taken its place as the current Haiku, namely Claude Haiku 5.5, and that migrating is worth considering.